**Q: Claude Code finds Bedrock inference profiles by itself at startup. I assumed those win over anything I configure. And will it rewrite an ARN that I put in `modelOverrides`?**

The precedence runs the other way. `modelOverrides`, the setting that maps Anthropic model IDs to provider strings, replaces the built-in model IDs that back each entry in the `/model` picker. On Amazon Bedrock its entries take precedence over any inference profiles that Claude Code discovers automatically at startup. Your ARN also stays untouched: values that are already provider-native, such as Bedrock inference profile ARNs or Microsoft Foundry deployment names, are passed to the provider as-is.